**Group-to-profile mapping on a Claude Desktop bootstrap server**

Group-to-profile mapping is the common design for a Claude Desktop bootstrap server, the HTTPS endpoint an organization hosts to return each user's configuration as JSON. Each directory group or app role gets one configuration profile. With Microsoft Entra ID, the admin defines an app role on the registration, such as `cowork-power-user`, and assigns it to a group under **Enterprise applications → Users and groups**. The server then reads the token's `roles` claim to select the profile. With Okta, a custom authorization server carries a `groups` claim, and the bootstrap server matches on `payload.groups`.